`messageStart` is always the first event in a text response streamed from Claude with Amazon Bedrock's `converse_stream`. After it come multiple `contentBlockDelta` events, which contain the generated text. Those are followed by `contentBlockStop`, then `messageStop`, and last of all `metadata`. This sequence is predictable, so code that iterates the stream can count on the events arriving in that order.